The `==` operator tests structural equivalence on parameter and response objects in the Anthropic Ruby SDK, meaning that it looks at the values the objects hold. Responses from two separate Claude API calls therefore compare as equal when both calls returned the same values. The behavior is inherited from `Anthropic::Internal::Type::BaseModel`.

```ruby
first = Anthropic::MessageParam.new(role: "user", content: "Hello, Claude")
second = Anthropic::MessageParam.new(role: "user", content: "Hello, Claude")

puts(first == second) # true
```